An architecture firm's spec-review tool works in two steps: it opens an agent run first, then looks up the project's allowance and tries to attach a spending limit. The second step always fails with a 400.

A session budget in Claude Managed Agents is create-only. Adding one to a session that was created without one is a 400, so the allowance lookup has to move ahead of creation. In Python:

```python
session = client.beta.sessions.create(
    agent=AGENT_ID,
    environment_id=ENVIRONMENT_ID,
    budget={
        "type": "limit",
        "max_list_cost": {"amount": "4000", "currency": "USD"},  # cents: $40.00
    },
)
```

Once a session has a budget, updates accept exactly two changes. One is changing the cap, up or down, to a value strictly greater than the consumed list cost (usage priced at public list rates). The other is removing the budget with `budget: null`, which cannot be undone.